# Questions and Answers: Marketing Spend, Visibility and Retention in the campaign-plan Skill

These answers reflect the campaign-plan skill, which Anthropic publishes in the marketing plugin of its `anthropics/knowledge-work-plugins` repository.

**What share of revenue goes to marketing?**
Under its percentage-of-revenue method, the skill gives 5-15% of revenue as the industry benchmark.

**Does the figure depend on the kind of business?**
It does. B2B (business-to-business) companies are typically at 5-10% and B2C (business-to-consumer) companies at 10-15%. For startups and growth-stage companies, the skill says investment is often 15-25% of revenue.

**How should long-term and short-term spending be handled?**
Within the marketing budget, the skill advises allocating across both brand, which it labels long-term, and performance, which it labels short-term.

**How does a team tell whether an awareness campaign worked?**
The skill lists five metrics for that campaign type. How many people saw the campaign is captured by reach/impressions. An increase in brand conversations shows up as brand mention volume. Share of voice compares your mentions with competitors' mentions. People arriving at your site unprompted count as direct traffic, and audience building is tracked through social follower growth.

**What is measured in a retention/engagement campaign?**
Improvement in customer retention is read from churn rate change, and interactions with campaign content from engagement rate. Satisfaction improvement is read from a change in NPS (Net Promoter Score) or CSAT (customer satisfaction score). Expansion revenue is measured as upsell/cross-sell revenue, and feature adoption tracks usage of the promoted features.

**Do the awareness and retention/engagement lists share any metric?**
No. Each has five metrics, and none appears in both.